Five stages, run in sequence, separate an approved content brief from a staged campaign in Anthropic's small-business plugin. The posting calendar comes first, then an asset inventory, then Canva designs, then copy, and HubSpot staging comes last. Owner approval gates every one of the five, so the business owner signs off at each stage along the way. The skill organized around this sequence is canva-creator.